Standard and premium seats are the two seat types that admins can assign on Claude Team and Enterprise plans, as Anthropic described on August 20, 2025. The admin picks the type according to each user's requirements and role in the organization. A user with a premium seat has access to both Claude and Claude Code, Anthropic's coding agent, and can work with Claude throughout the entire development lifecycle.